**Worked example: a Python migration at Jane Street with Claude Fable**

Anthropic's case study of the trading firm Jane Street describes one researcher's project in two stages.

1. **Refactor.** The researcher had built a large Python application whose code had become sprawling. He used Claude Fable to reorganize it into a clean structure.
2. **Migrate.** With the structure in order, he moved the codebase to a more robust language. The migration took about a week, and the case study says that similar work would normally have taken a team months.

The project illustrates a broader claim in the case study, which is that Claude Fable enables Jane Street's agents to take on longer, multi-step tasks. Anthropic also reports that Fable has cut the time the firm needs to run experiments and to test new financial tools.

Jane Street singles out one quality in Claude Fable, which it calls "research taste." The term means the judgment to pursue reasonable strategies and produce thoughtful work. In the case study's description, the agents check their own work, accept more complex projects and stay focused on long-term goals.

A separate figure gives a sense of the change in individual output at the firm. One Jane Street researcher estimated completing about 50% more analysis than a year earlier, and the case study summed up the effect as more studies, tested faster.